**Q: Quickest way to open the Windows crash timeline? Chasing an Excel hang during a Claude for M365 session.**

The tool you want is Reliability Monitor. Press Windows+R and run:

```text
perfmon /rel
```

The `/rel` option starts Reliability Monitor, which lays out app crashes and hangs day by day. Check the time the user gave you to confirm that the Excel problem happened, and scan other days to see how often it comes back. This record exists on Windows only. Event Viewer is the next record to read, since it distinguishes a crash from a hang.